**Since MacOS-MCP is in the Claude marketplace, I assume it only works with Claude models. Is that right?**

No. According to its listing, MacOS-MCP works with any language model. The listing names this feature "Bring Your Own LLM/VLM", which leaves the choice of model to whoever runs the server. The same feature description adds that MacOS-MCP optionally provides visual snapshots when they are needed, so visual input is available but is described as optional. MacOS-MCP itself is an open-source MCP server that connects AI agents with the macOS operating system, and although its marketplace page has an "Add to Claude" button, the stated model support is not limited to Claude.